A graduate student keeps a lab dashboard in PHP and wants Claude to run calculations on experiment data instead of estimating them in prose. The dashboard uses version 0.2.0 of the Anthropic PHP SDK (anthropic-sdk-php). After he updates it, the lines that set per-request options stop working.

The update was the right move. Version 0.3.0, released on 2025-09-02, added support for the `code-execution-2025-08-26` tool, the code execution tool he was after. The failure comes from that release's one breaking change: `RequestOptions` began to use builders. He rewrites the places that create `RequestOptions` to use the builder style. Version 0.3.0 also exposed streams and pages in the public namespace, so his code can refer to them there.